A community choir's rehearsal-notes app has a settings dropdown for choosing a Claude model. Its developer wants a badge beside each model listed for the feature that makes resending a refused request to another model cheaper.

That feature is fallback credit, a Claude Platform beta enabled with the header `fallback-credit-2026-07-01`. A retry that sends the refusal's token is billed at cache read prices, which differ by model. Ten models in four families are listed as supported:

- **Opus:** `claude-opus-5`, `claude-opus-5-5`, `claude-opus-5-6`
- **Sonnet:** `claude-sonnet-5-5`, `claude-sonnet-5-6`
- **Fable:** `claude-fable-5`, `claude-fable-5-1`, `claude-fable-5-2`
- **Mythos:** `claude-mythos-5-1`, `claude-mythos-5-2`

The version numbers differ between families, so the badge logic should match these exact model IDs and not the family name alone.